To power its "Try again" button, a sheet-music annotation app stores the approval link from a teacher's first attempt and reopens it. A teacher who signed in with the wrong Claude account got `access_denied`, switched accounts, pressed the button and landed on an error page.

Retrying linked billing (beta on Claude Platform) after `access_denied` takes a new pushed authorization request, which is the request the app creates before sending someone to approve. The stored link fails because the `request_uri` from each such request works once and expires 10 minutes after creation. With a used or expired one, the approval page displays an error and doesn't send the browser back to the app.

The button should call the app's backend, which creates a fresh pushed authorization request and sends the teacher to approve with it.